**Q: Drafting a ticket for our admin to hook a tunneled MCP server up to claude.ai. What goes in it?**

For a Claude Enterprise MCP tunnel, give an Owner the connector URL, the authentication settings to pick, and the OAuth client ID if there is one. The Owner's steps are:

1. Open **Organization settings > Connectors** and click **Add** or **Add connector**.
2. Choose the custom connector option, and **Web** if asked for a type.
3. Enter the URL, check or enter the name, and choose the authentication settings.
4. Keep **Tunnel OAuth configuration** off and click **Add**.

Before filing, check your OAuth authorization server. If it's inside your network or its source-IP allowlist blocks Anthropic, a different procedure can replace these steps.